Turning the camera on or off in the Zoom Video SDK for Windows uses `startVideo()` and `stopVideo()`, changing cameras uses `switchCamera(deviceId)`, and listing them uses `getCameraList()`; all four belong to the object returned by `sdk->getVideoHelper()`. Sound has a separate helper. Starting audio with `startAudio()`, muting and unmuting with `muteAudio(user)` and `unmuteAudio(user)`, and listing devices with `getMicList()` and `getSpeakerList()` all go through `sdk->getAudioHelper()`.